The address mcp.makebox.ai is where the Seasonal Planner for Etsy plugin's connector links to, as stated on the plugin's page in the Claude marketplace. This plugin helps Etsy sellers see when to prepare for holidays such as Christmas and Halloween, which listings fit, and which tags to change. Among its included components, the one that makes the connection to that address is named Makebox.